Asking Claude in Claude Desktop to show which shortcuts are saved in the browser extension, or to start one of them, relied on tools that were taken out on 2026-11-03. The release that dropped them was v4.16336.0, which bundled Claude Code 2.1.317. The shortcuts in question are the ones saved in the Claude in Chrome extension.